Reviewing a pull request for a car-repair estimate chatbot, an engineer finds code that re-inserts old parts lookups and re-adds cache markers after every customer reply. The comment says Claude Haiku 4.5 "drops old context," and the author feared lookups would vanish or shift.

The code can go. Claude Haiku 4.5 keeps only the thinking of the turn in progress, and its stripping touches thinking blocks, the model's reasoning, and nothing else. When a customer's text message triggers it, the request that the Claude API processes has the same user and assistant messages in their original order. Each `tool_use`, each `tool_result`, all text, and every prompt caching breakpoint stays in place.

The chatbot can simply send the history back unchanged, thinking blocks included. The one side effect to plan for is in the cache: messages miss from the first removed thinking block onward.